**Why the Pitch Agent template splits its work**

The Pitch Agent managed-agent template in Anthropic's anthropics/financial-services repository divides its job among leaf workers, the subordinate agents that each handle one part, using a task-decomposition split. According to the template's README, the split is "less about untrusted inputs" because the data comes from the CapIQ and Daloopa MCPs (Model Context Protocol connectors). The README places more weight on two other reasons: parallelism and artifact isolation.